**I'm new to this and keen to start coding a Claude support chatbot. What should I do first?**

Hold off on code and outline an ideal customer interaction. Anthropic's customer support guide for Claude Platform recommends this before building: describe how and when you expect a customer to interact with Claude, turn by turn. The outline helps you work out the technical requirements of your solution. In the guide's car insurance example, the outline includes a point where Claude requests a quote generation API tool.

You might also find it useful to write the actual words that the customer and Claude would say. Real wording gives you a sense of the tone, response length, and level of detail you want from Claude.